**Which API format does the gateway expose?**

Nearly every gateway used with the Claude Office add-in exposes Anthropic's `/v1/messages` API, since LiteLLM, Portkey and Kong default to it. The exception is a thin proxy that keeps the upstream provider's wire format: Bedrock's `/model/{id}/invoke…` or Vertex's `…:rawPredict`. For such a proxy, the admin aims `gateway_url` at the pass-through path, such as one ending in `/bedrock` or `/vertex_ai/v1`, and names the format by choosing `bedrock` or `vertex` as the value of `gateway_api_format`.